**Claude API memory tool: purpose and data limits**

The memory tool is the Claude API feature for storing and retrieving information across conversations. Claude works with files in a `/memories` directory, and those files persist between sessions, so something written today can be read in a later conversation. Two warnings apply to the contents. Secrets, including API keys, passwords and tokens, must never go into a memory file. User data containing personally identifiable information (PII) needs caution: check data privacy regulations such as GDPR and CCPA before persisting it.